**Is a 500-token thinking budget OK? What about one equal to `max_tokens`?**

*Older Claude model, from before adaptive thinking. Ruby SDK. Trying to find the legal range.*

Neither value fits. On older models, you turn on extended thinking with `type: "enabled"` plus a `budget_tokens` number, and that number has two bounds: it must be at least 1024, and it must be less than `max_tokens`. A budget of 500 is under the minimum, and an equal value isn't "less than."

These arguments to `client.messages.create` satisfy both rules:

```ruby
max_tokens: 16000,
thinking: { type: "enabled", budget_tokens: 2048 }
```

Keep this form to older models. Fable / Mythos 5/5.1/5.2, Opus 4.6+ and Sonnet 4.6+ should use adaptive thinking instead.